Tomás, a freelance developer building a booking tool for a yoga studio, has a handler that works when he calls it on his own machine. Zoom's notifications never show up, though, and his app sits behind a reverse proxy shared with two other services.

The first check in the webhooks runbook of the Zoom plugin, part of Anthropic's knowledge-work-plugins repository, is endpoint reachability. It has two conditions. The receiver must be a public HTTPS endpoint that Zoom can reach, and any reverse proxy must route requests to the correct service path. Tomás needs to confirm both: that the address is public and served over HTTPS, and that his proxy sends the webhook path to the booking service instead of one of its neighbors.

The runbook's reachability check, with his own route substituted, is:

```bash
curl -sS -i "https://your-domain.example/webhook"
```